The `comment` field of an attestation in the Compliance API's Security posture results response is always `null`, because the endpoint (`GET /v1/compliance/organizations/{organization_id}/security_posture`) returns no comments. This holds even when the Security posture page displays a comment for that attestation. The top-level `comments_status` field is either `not_enabled` or `not_permitted`. Neither a `null` comment nor the value `not_enabled` shows that the attestation lacks a comment.